`managed-settings.d` is a folder whose files count as Claude Code managed settings, the administrator policy for Claude Code. The folder sits in the same directory as `managed-settings.json`: `/Library/Application Support/ClaudeCode/` on macOS, `C:\Program Files\ClaudeCode\` on Windows, and `/etc/claude-code/` on Linux and Windows Subsystem for Linux (WSL). An administrator who checks a machine for existing managed settings before adding a key includes this folder in the check.